**Q: I've used Slack for years, and I recall that code goes in backticks and a quote starts with an angle bracket. Do I have that right, and what about lists?**

Yes on both counts. The slack-messaging skill, in the partner-built Slack plugin of the anthropics/knowledge-work-plugins repository, documents these forms for mrkdwn, Slack's own markup syntax. Inline code is wrapped in single backticks, as in `` `code` ``, and a code block is wrapped in triple backticks, as in `` ```code``` ``. A quote is written `> text`. A bulleted list item starts with a dash or a bullet character, so `- item` and `• item` are both valid. A numbered list item uses a number followed by a period: `1. item`.